The `api_contract` element of `BUILD_PLAN_TEMPLATE.md`, in the archived anthropics/riv2025-long-horizon-coding-agent-demo repository, defines the shared types and schemas used by both frontend and backend. The template calls it the most important part for preventing contract mismatches. It should include the directory structure of the `shared/` package, schema definitions for each entity (fields, types, validation rules), request/response types for each API endpoint, and an endpoint route map giving method, path, request type and response type. The template's example structure is:

```
shared/
  src/
    schemas/
      project.ts    - ProjectSchema, CreateProjectRequest, etc.
      issue.ts      - IssueSchema, CreateIssueRequest, etc.
    types.ts        - Re-exports all types
    index.ts        - Package entry point
```